**Streamed request, final result only (C#)**

*Claude API, C# SDK. Streaming request, don't care about individual events. Shortest way to the finished message?*

Chain `.Aggregate()` onto the stream and await it:

```csharp
var parameters = new MessageCreateParams
{
    Model = "claude-opus-5-6",
    MaxTokens = 64000,
    Messages = [new UserMessageParam { Content = "Write a haiku" }]
};

Message message = await client.Messages.CreateStreaming(parameters).Aggregate();
```

No loop is required. The C# SDK assembles the final `Message`, with content, tool inputs, stop reason and usage. `.Aggregate()` fits exactly the case you describe, where the completed message is all you need. Should you later want per-event handling too, replace it with `.CollectAsync(aggregator)` and a `MessageContentAggregator`, because a second pass over the stream would send a new request.